A finance partner at a marketing agency keeps a spreadsheet in which staff note which client each Claude Desktop conversation was for. Half of the rows are empty, and he asks IT whether labels can be made mandatory in the app.

The managed setting to look at is `usageTags`, which is in beta. Claude Desktop v19.28495.1 (2026-12-15, also covering 19.28495.0) added two options to it: `chatsAndSessions` and `header`.

The option `chatsAndSessions` takes one of three values: `off`, `optional`, or `required`. If it's unset, it counts as `off`, so updating the app alone changes nothing for chats and sessions. For the agency's goal, the administrator sets `chatsAndSessions` to `required` within `usageTags`. A team that prefers to leave the choice to each person would use `optional`.